A corporate strategy manager has asked Claude for a deck comparing her company with its rivals, and she wants to know what review happens before Claude calls it done. The competitive-analysis skill answers this. It is part of the Market Researcher agent plugin in Anthropic's financial-services GitHub repository, and it ends with a quality checklist that Claude is to run before finishing a competitive landscape deck.

The checklist has four categories. Prompt fidelity asks whether the deck matches what she requested. Data consistency covers whether the numbers match her source files and agree across slides. Layout deals with overflow, overlap and clipping. Content looks at citations, fiscal periods, slide titles and chart objects. The repository's README adds that its agents draft work product for review by a qualified professional, so her own sign-off still follows.